**It's only a local prototype of Claude Managed Agents in Java, so I was going to paste my API key into a string constant for now. Fine?**

Don't hardcode the key, even for a prototype. The default initialization in the Anthropic Java SDK is the one preferred for local development, and it needs no key in your code:

```java
import com.anthropic.client.okhttp.AnthropicOkHttpClient;

var client = AnthropicOkHttpClient.fromEnv();
```

`fromEnv()` resolves credentials from the environment. It can use `ANTHROPIC_API_KEY`, or `ANTHROPIC_AUTH_TOKEN`, or a profile created by `ant auth login` in the Anthropic CLI. Supply one of those, and the resulting `client` is what you use for Managed Agents calls such as `client.beta().agents().create`.